Finding out who owns a company listed on the Indonesia Stock Exchange involves several data sets: holders above the 1% and 5% thresholds, KSEI ownership broken down by investor type, insider transactions and relationships among shareholders. Claude can draw on all of these as shareholder composition data when a user adds the Invezgo connector from the Claude marketplace.